**Checking your access or signing out a session in Claude for Government**

To confirm what access you hold, or to sign out of a place where you are still logged in, use a browser. Add `/gateway` to the end of your agency's Claude for Government address and sign in to the web portal. Your identity and access are on the page named Account. Every active sign-in has a row with its own Sign out control on the page named Sessions.